Claude Sonnet 5.6 departs from Claude Sonnet 5 in four listed specifications. Adaptive thinking, in which the model decides how much to think, is always on in Claude Sonnet 5.6, while it is on by default in Claude Sonnet 5. The `effort` parameter defaults to `medium` on the Claude API instead of `high`. The reliable knowledge cutoff moves from Jan 2026 to Oct 2026. Prompt cache reads cost 5% of the base input price, down from 10%.